Rosa, a backend developer working behind her company's gateway, finds that Claude Code suddenly wants her sign-off on nearly every command. Her terminal shows:

```text
Auto mode can't check actions in this session, so this one needs your approval
```

Auto mode normally has a classifier check actions such as shell commands before they run. This prompt appears when two conditions hold together: server-side checks aren't reaching the session, and the API has stopped accepting Claude Code's fallback classifier requests. In that state Rosa approves most of the actions auto mode would check, or they're denied.

Moving to another interface won't avoid it. On Claude Code v2.1.337 or later, the VS Code panel and the Desktop Code tab ask too. Stopping the prompts on those versions starts with having the gateway pass the server's checks through.